**Will switching my worker to `log_only` freeze the whole memory store? I still need the agent's new notes to be saved. Self-hosted Claude Managed Agents, Python.**

Your notes will still be saved. On `EnvironmentWorker`, the SDK helper that runs tool calls in your own sandbox and syncs attached memory stores, `memory_sync_deletions` governs one thing: whether a file removed in the sandbox also gets deleted from the store. TypeScript calls the option `memorySyncDeletions`, and Go calls it `MemorySyncDeletions`.

The accepted values are `"enabled"`, `"log_only"` and `"disabled"`. Under every one of them, files the agent changed are uploaded and remote changes are downloaded exactly as usual. With `"log_only"`, the only difference is that would-be deletes are written to the log and not carried out.